**`MessageStream#accumulated_message` (Anthropic Ruby SDK)**

`accumulated_message` returns the accumulated `Message` object of a stream in the Anthropic Ruby SDK. It is called on the `MessageStream` that `client.messages.stream` returns, and it blocks until the stream has been read to completion. Calling it after you have iterated the entire stream with `stream.each` also works, as below.

```ruby
stream.each do |event|
  case event
  when Anthropic::Streaming::TextEvent
    print(event.text)
  end
end

accumulated = stream.accumulated_message
puts("accumulated message: #{accumulated.to_json}")
```